An organization using Claude Tag may want one trusted person to keep maintaining a Slack channel's instructions while the scope's Channel member edits setting stays at **Block**. On the Enterprise plan, there's a role for which that setting doesn't take away instruction editing, and it doesn't require making the person an Owner. Naming the person a channel manager for that channel gives them the ability to edit the channel instructions regardless of **Block**.